**Getting a Claude Code update now and reading the result**

To skip the wait for Claude Code's next background update check, run `claude update` in your shell. A line that finishes with `to version <new version>` means a new version was installed. `Claude Code is up to date (<version>)` means nothing newer was available. If the message is `Claude is up to date!` instead, the install is one managed by Homebrew, WinGet or apk.